A `file_id` in the Claude Files API is valid across the whole workspace in which the file was uploaded. Any request made in that workspace can reference it, because files are not tied to an end user, a conversation, or a session. The ID therefore doesn't prove that the person supplying it should see the file. For that reason, an application must never accept file IDs from untrusted sources and forward them into Claude requests.